To end Claude's connection to an agency's Outlook, OneDrive, SharePoint and Teams content, empty two fields, **Tenant ID** and **Client ID**, and save. Do it at every level that has the setting, such as a group scope. Expect a lag, because a running Claude Desktop holds on to the connection until its next relaunch. Those fields are on the Config page's **Microsoft 365** card in Claude for Government, and clearing them disables the Microsoft 365 connector.